Last quarter, Siobhan's team quietly let Claude reach the shared drive, and she spent a week answering worried messages: had it been switched on for everyone, and whom should people ask about other tools? The wiki is next, and she wants a calmer launch.

Connectors, which give Claude access to other applications, are the most visible change in a Claude Enterprise rollout, because members notice as soon as Claude can reach data directly. Siobhan should announce each connector as it becomes available. The message should state what does and doesn't change: the wiki connector is now available, but each member still chooses whether to turn it on. It should also tell members to send requests for new connectors to the organization's named access owner, the person through whom those requests are routed.